Two accountants sit side by side. One adds a plugin marketplace from the main part of the app, and the other can manage it only in **Code**. Their help desk technician suspects a permissions mix-up, but the device and the app version are worth checking first.

Claude Desktop on third-party (3P) fetches a marketplace that a user adds outside **Code** inside the sandbox of Claude's virtual machine. On a device that can't run the virtual machine, users can add a marketplace only in **Code**.

Older versions are stricter. Before Claude Desktop 19.28495.1, users can add a marketplace outside **Code** only on a device that runs tasks in the virtual machine. The technician checks whether the second accountant's device can run the virtual machine and, on an older version, whether it runs tasks there.